Hours or even days can pass between the deletion of a cloud session's chat, by the Claude Compliance API or a retention policy, and the matching entry in the Activity Feed. That late entry is stamped with the deletion time, so it falls inside a window a collector may already have read. Revisit those earlier windows and drop entries whose `id` was stored before. The activity type that calls for this handling is `ccr_session_deleted`.